Claude Desktop 6.28899.6 is the earliest version that administrators should deploy on Windows 10 and Windows Server 2022 when they roll out the app for Claude for Government. On those two operating systems, Cowork, the agentic workspace in Claude Desktop, can fail to start on earlier versions of the app. A separate limit applies to devices in Windows S mode, which cannot run Claude Desktop at all.